**Where does `cache_control` go when my prompt ends with a timestamp?**

*Claude Messages API. Fixed instructions first, then current time, per-request context and the user's message. Marker on the final block, right?*

No, move it earlier. The block carrying `cache_control` is the cache breakpoint, and it belongs on the last block that remains identical from one request to the next. Your prompt has a static prefix and a varying suffix, so the right spot is the end of the prefix:

1. Fixed instructions: put `"cache_control": {"type": "ephemeral"}` on the last of these blocks.
2. Timestamp: no marker.
3. Per-request context: no marker.
4. Incoming message: no marker.

A cache hit needs identical content up to and including the marked block, which a block that differs on each request cannot provide.